**Q: Our team drafted eight personas split by age and region. I assumed that's the sort of thing Anthropic's product-management plugin would recommend. True?**

A: It would not, on two counts. The plugin's `synthesize-research` skill lists demographic personas, those defined by age, gender or location instead of behavior, as a common mistake. Its reasoning is that behavior predicts product needs better than demographics do. The skill also counts having too many personas as a mistake: it calls 3-5 the sweet spot and says that more than that are not actionable. Eight personas split by age and region would run into both warnings, so following the skill would mean regrouping users by behavior and cutting the set to between three and five.